`server.addr` is the setting that tells a self-hosted Claude Managed Agents server which address to listen on. Its default is `127.0.0.1:8400`. Operators can set it in the server's YAML settings file, where it is the `addr` key inside the `server` section, or through the environment variable `CMA_SERVER__ADDR`. When both are present, the variable overrides the file.

```yaml
server:
  addr: 127.0.0.1:8400
```